**I'm wiring up engagement reporting for Zoom Virtual Agent. Which endpoints give engagements and their details, and what are the exact operation IDs?**

Three GET operations in the Report tag of the Zoom Virtual Agent (ZVA) API share the `/virtual_agent/report/engagements` prefix. The first gets ZVA engagements, the second gets ZVA query details, and the third gets ZVA variable details:

```
GET /virtual_agent/report/engagements                 GetZVAEngagements
GET /virtual_agent/report/engagements/query_details   GetZVAQueryDetails
GET /virtual_agent/report/engagements/variables       GetZVAengagementvariabledetails
```

Copy the third operation ID carefully, because its casing differs from the other two: everything after `GetZVA` in `GetZVAengagementvariabledetails` is lowercase. The IDs are given here as listed in the Virtual Agent reference of the partner-built Zoom plugin for Claude.